**Choosing between `"us"` and `"global"`**

Which geography serves an agent's model requests can be pinned in Claude Managed Agents, and there are two values to choose from: `"us"` and `"global"`. Pinning depends on the model, and a 400 comes back if the selected model lacks support for geographic inference pinning. The value goes next to the model ID under the key `inference_geo`:

```json
{"id": "claude-opus-5-6", "inference_geo": "us"}
```

That object is the value of the agent's `model` field.